**`Elicitation` and `ElicitationResult`**

`Elicitation` is the Claude Code hook event that fires when an MCP (Model Context Protocol) server requests user input during a tool call. Such a request is called an elicitation. `ElicitationResult` fires later in the same exchange: after the user responds, and before the response is sent back to the server.